**Q: Google Cloud user here. Do I split ZDR-eligible and ineligible customer traffic by project or by workspace?**

That depends on which offering you use. For zero data retention (ZDR), each group of end customers gets its own:

- **Workspace** on Claude Models on Google Cloud (Anthropic managed), as on the Claude API and Claude Platform on AWS.
- **Google Cloud project** on Claude Models on Google Cloud (Google managed). Send your Anthropic account team the project numbers and say which group each one serves.
- **AWS account** on Amazon Bedrock. Send the account team each group's account IDs.
- **Azure subscription** on Microsoft Foundry, with eligible end customers in one that has Legacy ZDR. Send the account team each group's subscription IDs.